**I assumed the Compliance API event for registering our own bucket would list AWS, Azure or GCP, the way the CMEK key event does. Is that right?**

No, the two events differ. The CMEK activity `org_external_key_created` has a `provider` field whose values include `"azure"`, but the bucket event uses a different structure with two options. In the feed at `GET /v1/compliance/activities`, `org_external_storage_created` records that an organization registered a storage bucket it owns as External Storage.

Its `provider_config` field holds the bucket's cloud provider along with its settings there. That value is either an `Aws` object, which describes an Amazon S3 bucket, or a `Gcp` object, which describes a Google Cloud Storage bucket. The activity also gives the new storage's tagged ID in `external_storage_id`.